The **Expires** field appears in the Claude Console's **Create key** dialog and controls the duration of a Developer API key, the secret that lets code call the Claude API. Its value is permanent for that key: after creation, there is no way to edit it. Decide how long the key should last before you finish the dialog.